An astronomy lab's observation-log tool has a shared Python helper that logs in to Claude with a copied key. A researcher now plans to point it at a Claude Mythos model and asks whether the helper can stay as it is.

It needs a change. Claude in Microsoft Foundry supports two authentication methods, API keys and Microsoft Entra ID tokens, and for Claude Mythos models you use Entra ID tokens. Entra ID lets you manage access with Azure role-based access control. Enable Entra ID authentication for the Foundry resource, run `pip install azure-identity`, and give the Python SDK client a token provider:

```python
from anthropic import AnthropicFoundry
from azure.identity import DefaultAzureCredential, get_bearer_token_provider

token_provider = get_bearer_token_provider(
    DefaultAzureCredential(), "https://ai.azure.com/.default"
)

client = AnthropicFoundry(
    resource="example-resource",
    azure_ad_token_provider=token_provider,
)
```